Backoff, meaning longer waits between attempts, is the right reaction in two cases when deleting a project in claude.ai's new projects experience: the request timed out, or the server answered with a 5xx status. Repeat the call in either case, unless the response includes `x-should-retry: false`, which rules out another attempt. Claude Enterprise organizations apply this to the Delete project endpoint of the Compliance API.